**The round trip of a vault secret: out through egress and back**

Follow one request made by an agent in Claude Managed Agents (beta) that uses an `environment_variable` vault credential. This credential type isn't yet supported with self-hosted sandboxes.

**Stage 1: inside the sandbox.** A CLI reads its environment variable and receives an opaque placeholder. All local processing works on that placeholder. A client that checks the key's format at startup might reject it here. A client that computes a signature from the secret, such as one using AWS SigV4, computes it from the wrong input, and the signature is invalid.

**Stage 2: egress.** As the request leaves, the placeholder is replaced with the real secret. A client benefits only if it copied the value verbatim into a request part that the credential's `injection_location` enables, either `header` or `body`. Enabling `header` alone is the narrower choice: most services expect API keys there, and bodies are often composed from whatever content the agent is handling.

**Stage 3: the service.** The request now carries the key's full authority. Whatever that key permits, the agent can do, so grant it only the permissions the agent needs.

**Stage 4: the response.** Substitution has no inbound counterpart. If the request traded the stored secret for a session token, as an OAuth client-credentials grant does, that token reaches the sandbox unredacted. For such exchange-based flows, run the exchange yourself and store the token it returns in the vault, rather than storing the secret that obtains it.